**The submissions dashboard at claude.ai/directory/manage**

The submissions dashboard is a part of the developer portal, located at claude.ai/directory/manage, that an organization gets when it submits a connector to the Claude directory. It is meant for connector authors who have already made a submission. From the dashboard, an author can follow a submission as it moves through review, watch the health and usage of a server once it is published, and edit the directory listing.